A design agency's project assistant talks to Asana through wrapper code written in-house, and its system prompt has swollen with the agency's handbooks. The developer wants to retire the wrappers and move the handbooks somewhere better.

Two optional fields of `agents.create()` in Claude Managed Agents fit. The `mcp_servers` array holds MCP server connections, which supply standardized third-party capabilities such as Asana or GitHub. An agent can have at most 20 servers, and every server's name must be unique, so two connections cannot both be called the same thing. MCP tools themselves appear in the agent's `tools` array as `mcp_toolset`.

The handbooks suit the `skills` array, which provides customized best-practices context with progressive disclosure. Its ceiling is 500 skills per agent.